**We accepted the Platform Zero Data Retention terms. Aren't our workspaces ZDR now?**

*Our admin accepted in the Verification Portal, so I assumed retention was off everywhere. We never had Legacy ZDR, if that matters.*

It does matter. On Claude Platform, an organization without Legacy ZDR (zero data retention) has standard data retention on its workspaces, and accepting the Platform Zero Data Retention terms doesn't alter that by itself. Talk to your Anthropic account team about getting Legacy ZDR, and do so before you separate the traffic of eligible end customers (your customers who qualify for ZDR) from everyone else's. To see what you have today, check a new workspace's setting on the Data retention page in the Claude Console.